**Q: How do I see which subagents run together in production, and whether my eval covers those combinations? Anything to install?**

The single-agent-loop skill in Anthropic's single-agent-loop-kit repository has two scripts for this. Like all of its scripts, they are plain Python 3 with no dependencies.

```text
scripts/coupling_map.py traces.jsonl
scripts/chain_coverage.py <traces> <flow dir> baseline
```

`coupling_map.py` shows which subagents carry the traffic and which ones always run together. `chain_coverage.py` lists every set of agents that run together in production, called a chain, along with the eval tasks that cover it. It fails when a chain has no task. The flow dir is the folder with one subfolder per variant, and `--help` gives each script's details.